Server logs at an antique furniture auction house puzzle the operations engineer. The Claude assistant's lot lookups show up as traffic from the company's backend, yet its web searches for comparable sales leave no outgoing search requests there.

This split is how tool use on Claude Platform works: the kind of tool decides who runs the call. The lot lookup is a client tool. Claude returns a `tool_use` block, the developer's application runs the operation, and a `tool_result` goes back. Web search (`web_search`) is a server tool, so Anthropic runs it on Anthropic's own infrastructure.

For planning, the engineer provides execution code for each client tool and none for running the search. One exception matters: server tool results arrive directly unless Claude calls the server tool in the same group of parallel tool calls as one of the client tools.